**Why do I get a 400 when I cache the last tool in my list with tool search on?**

*I always put `cache_control` on the final tool in my `tools` array. After adding tool search to my Claude API requests, that returns a 400. What changed?*

Check whether that final tool has `defer_loading: true`. The tool search tool lets Claude find and load deferred tools on demand, and `defer_loading: true` is the flag that marks a tool as deferred. A deferred tool can't also carry `cache_control`, and the API rejects the combination with a 400 error.

The fix is to move the prompt cache breakpoint. Remove `cache_control` from the deferred definition and put it on a non-deferred tool, such as one of the frequently used tools that you load up front.